**Questions and answers: unfamiliar threads in a Managed Agents session**

These answers cover Claude Managed Agents (beta) sessions with dynamic workflows, in which the agent starts workflow runs and the server creates session threads for them.

*A thread's `agent` has no `id` or `version`. Is the data incomplete?*
Check for `type: "inline"`. An agent that the workflow itself defines is an inline agent, and it has no `id`, `version` or `multiagent`. Its `name`, `description` and `system` are the ones the workflow supplied, and its other fields are what that agent runs with.

*A thread shows the snapshot of one of my own agents. Did the coordinator delegate to it?*
Not necessarily. An agent listed in `workflows.predefined_agents` appears on a run's thread as a snapshot, just as a roster agent does on a delegated thread. Look at `workflow_run_id`: it holds the run's ID on a run's thread and is `null` on every other thread. The `session.thread_created` event follows the same rule, so grouping can happen as threads are announced.

*Why did archiving a thread return a 400?*
If `error.details.error_code` is `"workflow_run_open"`, the thread belongs to a run that is still open, and clients can't archive it then. The exception is a thread that the server has already archived. The call is unnecessary in any case.

*A thread became `terminated` while its run was still going. Did it crash?*
That status marks an archived thread. The server may archive one once it returns its result or the run has finished with it, and does so no later than the run's end.

*What about a call that the thread had waiting on my client?*
It is void. The server stops a thread that is running or waiting on the client before archiving it.